**Worked Example: Drafting an Upgrade Plan for a Zoom SDK Integration**

Suppose a customer runs Meeting SDK Android at version `6.3.1` and relies on custom UI and chat. Using the SDK Upgrade Workflow from the partner-built Zoom plugin in anthropics/knowledge-work-plugins, a developer first confirms the four required inputs: product and platform (Meeting SDK Android), current production version (`6.3.1`), target version (here the latest stable release in the changelog, the usual choice), and critical features (custom UI and chat).

The developer then assembles the release ledger. Version `6.3.1` is left out because the lower bound is exclusive, while the target is included. Each later release gets an entry with its version, date, URL, breaking/deprecated notes and required migration actions, ordered from lowest version to highest.

Next the ledger is divided into hops, meaning upgrade stages. Patch and minor jumps can often be grouped, and major changes should be isolated in dedicated hops. The recommended pattern is `current -> next safe checkpoint`, then `checkpoint -> next major boundary`, repeated until latest.

The results go into the workflow's Markdown template, which covers one product/platform:

```markdown
## Upgrade Plan: <product/platform>

- Current: <x.y.z>
- Target: <a.b.c or latest>
- Source feed: <rss_url>

### Hop 1: <x.y.z -> x.y+1.z>
- Release notes:
  - <url>
- Breaking/deprecations:
  - <item>
- Required changes:
  - <item>
- Validation:
  - <item>

### Hop 2: <...>
...

## Deprecated -> Replacement Map
- <old> -> <new>

## Risks
- <risk>

## Rollback
- <rollback step>
```

Here the header names Meeting SDK Android and `Current` reads `6.3.1`. Each planned hop becomes its own block listing release notes, breaking changes and deprecations, required changes and validation.